**`VOYAGE_API_KEY`**

`VOYAGE_API_KEY` is the environment variable that holds a VoyageAI API key. VoyageAI is the provider recommended for generating text embeddings in a RAG (retrieval-augmented generation) pipeline built with the Claude API, since Anthropic doesn't currently provide embedding generation. Add the variable to the project's `.env` file, where it sits alongside `ANTHROPIC_API_KEY`:

```bash
VOYAGE_API_KEY="your_key_here"
```

Replace `your_key_here` with the key from your VoyageAI account.